A medical device distributor's contracts manager, who is not a lawyer, hears a rumor that the patent asserted against her company was obtained through questionable conduct. She asks whether that could keep the owner from enforcing it.

The infringement-triage skill, from the ip-legal plugin in Anthropic's claude-for-legal repository, handles this under unenforceability defenses in its utility patent workflow. It lists three flags: inequitable conduct, prosecution laches, and assignor / licensee estoppel. These are kept separate from the invalidity defenses such as anticipation and obviousness.

The skill marks all three the same way: "Each is attorney-only." Claude raises the flags in the triage and leaves the assessment to an attorney, with the patent mode output routing to patent counsel. The manager learns which defenses to put before a lawyer, but she gets no judgment on whether any of them applies.